**The AncestralFire plugin ships with a connector pointing at mcp.ancestral-fire.com, correct?**

Correct. Under "What's included," the Claude marketplace listing for AncestralFire, a genealogy and family history plugin, shows a connector named Ancestralfire with the note "Connects to mcp.ancestral-fire.com." Watch the spelling, because the hostname has a hyphen between "ancestral" and "fire" while the connector's name has none. The plugin's setup instructions include a Connect step, which comes after pressing Add and before opening a new chat. The connector is one of two included items, the other being a component named ancestralfire, written in lowercase.